A product manager at a construction software company sees that a test of Claude's report extraction failed on several cases. The results file shows only pass or fail, so she has to reopen every report to work out why.

The LLM judge, the second model that checks each answer, can return its reason along with its decision. In Claude Academy's Meridian example eval, the judge replies through structured outputs, where the response has to match a JSON schema sent with the request. That schema has two fields. `verdict` must be `correct`, `incorrect`, or `unknown`, and `explanation` is a short account of why the judge decided as it did. A response could look like this:

```json
{
  "explanation": "The answer names a risk the report does not raise.",
  "verdict": "incorrect"
}
```

The `explanation` field is what she reads to learn what went wrong with an answer.